Inspectors at a solar-installation company attach roof photos and PDF datasheets to an agent on a self-hosted Claude Managed Agents server. A developer is about to write a script that doubles "whatever size cap exists" so that big jobs never fail.

The cap is `limits.max_model_request_bytes` (`CMA_LIMITS__MAX_MODEL_REQUEST_BYTES`), the most bytes of messages that one model call can hold. Its default is `67108864`, which is 64 MiB. When the messages are too large, the server first drops images and PDFs and then summarizes. If the messages still don't fit, the session ends.

Doubling the value is right in only one case: the server sends its calls through a model gateway that accepts larger calls. Without such a gateway, the developer leaves the default in place. Any value other than the default should be at least 1 MiB.